Suppose several rounds of tuning a Claude-powered app leave the held-out test score slightly above baseline, yet the two confidence intervals overlap. The same verdict applies if a paired test across the eval cases comes back non-significant. The right recommendation is to leave the diff unmerged, admit that the needle did not move, and describe the experiments that extra budget would allow. In an eval hill-climb run through `/claude-api hillclimb`, such an outcome is described as a delta within noise of zero.